Up to 500 skill references can be attached to a single agent in Claude Managed Agents. A developer who wants an agent to have skills lists those references in an array on the agent object, and one who has no need for them omits it, since the field is not required. The array that carries this 500-entry ceiling is named `skills`.